**I've just dropped a new detector file into the anthropics/healthcare fraud-detection skill. I assume I now have to register it and update the scheme lists by hand?**

No, registration is automatic. The fraud-detection skill's `registry.js` auto-discovers new `scripts/dNN-<slug>.js` detector files, and SCHEME, LINKS, NEEDS_JUDGMENT and COVERED_SCHEMES derive automatically. In addition, `screen.js` writes the detector roster into the meta of `referrals.index.json` for the sandboxed workflows.

Three manual edits remain. The first is ROW_SPECS in `source-row.js`, needed only if your detector has a citable reference-table row. The second is the grid in `ARCHITECTURE.html`, and the third is a table row in `REFERENCE-DATA.md`. Those are the only places the skill expects you to touch by hand.